Security-Focused PR Reviews is a Claude Code Action workflow, described in the solutions guide at `docs/solutions.md`, intended for deep security analysis of sensitive repositories. It runs on pull requests that are opened or synchronized with new commits. The job reads contents and has write access to pull requests, security events and the ID token. Adding `track_progress: true` is optional and gives visual progress tracking during the review.

```yaml
name: Security Review
on:
  pull_request:
    types: [opened, synchronize]

jobs:
  security:
    runs-on: ubuntu-latest
    permissions:
      contents: read
      pull-requests: write
      security-events: write
      id-token: write
```